**No Kubernetes here, just VMs. Which SPIRE selectors identify a process that calls the Claude API?**

Use host-level selectors. A SPIRE registration entry maps runtime selectors to a SPIFFE ID, and each workload using Claude API Workload Identity Federation (WIF) through SPIRE needs one. Outside Kubernetes, a typical selector is `unix:uid:1000`.

You can also choose `unix:path`, though it has a prerequisite. The SPIRE Agent's unix workload attestor configuration must include this setting:

```text
discover_workload_path = true
```

Whichever selector you pick, keep a note of the entry's SPIFFE ID, because the Anthropic federation rule needs it as `subject_prefix`. This setup works wherever SPIRE Agent runs, including virtual machines and bare-metal hosts.